`aws-external-anthropic:ProcessEnvironmentWork` is meant for self-hosted sandbox workers on Claude Platform on AWS. This AWS IAM action authorizes five routes:

```text
GET  /v1/environments/{id}/work/poll
POST /v1/environments/{id}/work/{work_id}
POST /v1/environments/{id}/work/{work_id}/ack
POST /v1/environments/{id}/work/{work_id}/heartbeat
POST /v1/environments/{id}/work/{work_id}/stop
```

With them a worker polls for environment work items, acknowledges them, sends heartbeats, stops them and posts results. Only principals that run self-hosted environment workers should receive the action. It is part of the `AnthropicSelfHostedEnvironmentAccess` managed policy.